`GET /v1/organizations/plugins/{plugin_id}/versions/latest` resolves the word `latest` into a real version ID in the Claude Enterprise Plugins API. That ID is what an archive download requires, because the `/content` endpoint does not accept `latest`. The plugin object offers the other route: read its `served_version_id` or its `latest_version_id`. In the Python SDK, the lookup looks like this:

```python
client = anthropic.Anthropic()

version = client.organization.plugins.versions.retrieve(
    "latest",
    plugin_id="plugin_01Hq3vX8kZcN2mB7pR4tY9wL",
)
version_id = version.id
```